A paralegal has dismissed a restart prompt in Claude Desktop since yesterday morning. Today the app won't let her continue, and after she steps away for coffee it has relaunched by itself.

Her firm changed an inference credential on its bootstrap server, the HTTPS endpoint that supplies each user's configuration. That kind of setting applies only after a restart, as do local servers in `managedMcpServers` and, before Claude Desktop 20.12914.0, the model list. The app prompts the user to restart.

In Claude Desktop 1.40609.0 and later, the user can keep working for `relaunchEnforcementHours`, which is 24 hours by default. When that window ends, the app blocks further use until it restarts. It relaunches on its own after two minutes with no keyboard or pointer input and no Claude task running. Restarting at a convenient moment inside the window avoids the block.